**Choosing how to consume Zoom Realtime Media Streams**

Whether a project needs full protocol control decides which of two routes fits for consuming live Zoom meeting media. If it does, the Zoom plugin's RTMS (Realtime Media Streams) use case recommends writing a manual WebSocket implementation. For most use cases, the same page, found in Anthropic's knowledge-work-plugins repository, recommends the SDK instead. That SDK goes by the name `@zoom/rtms`.